While auditing disk use on a macOS build machine, Ingrid finds an unfamiliar folder tree in several developers' home directories. Some folders hold multiple versions of the same program, and she wants to identify each one.

These come from Claude Desktop SSH sessions, which run Claude Code on a remote machine. On Linux or macOS, Desktop uses these folders in the home directory of the user that it logs in as:

| Path | Contents |
| - | - |
| `~/.claude/remote/srv/` | Desktop's helper program, `server`, with one folder for each version |
| `~/.claude/remote/ccd-cli/` | Claude Code, with one file for each version |
| `~/.claude/remote/run/` | The helper's socket, its log, and the token that Desktop presents to it |
| `~/.claude/remote/plugins/` | Plugins, skills, and MCP server values that Desktop copies over |

A session uses other paths in the home directory as well, such as `~/.claude/uploads/`.